# Decision guide: is it the command, the connection or the API key?

When the Rust client from the Model Context Protocol (MCP) "Build an MCP client" tutorial does not reach a working chat with Claude, the point at which it stops shows where to look.

**You need a server to test against.** Use the Rust weather server from the MCP server quickstart. It has to be built before the client can launch it, after which a command similar to this one works:

```bash
cargo run -- ../weather-server-rust/target/debug/weather
```

**The server command does not start.** Check that the words after `cargo run --` form a complete command. A script needs its runtime, so `cargo run -- python ./server/weather.py` is right and `cargo run -- ./server/weather.py` is wrong, because a Python file is not necessarily executable alone. For a command that cannot be found, supply the absolute path or confirm that it is in `PATH`.

**The client connects and then exits.** A successful start prints the negotiated protocol version and the server's tools:

```text
Connected over protocol 2026-07-28 with tools: ["get_alerts", "get_forecast"]
```

Normally the interactive chat follows, with queries, visible tool executions and Claude's responses. An exit with key instructions means that `ANTHROPIC_API_KEY` is unset or empty. Choose either remedy: export the variable, or put `ANTHROPIC_API_KEY=your-api-key-goes-here` in a `.env` file in the directory where the client runs. The file is not mandatory, as the environment is read in its absence.

**The chat opens but queries fail.** An error that begins `Anthropic request failed with ...` lists the status and then the response body. The body states the reason, such as a key that is invalid or credits that are insufficient.